Deel is a customer of micro1, the recruiting company whose AI interviewer is built on Claude. According to Anthropic's micro1 case study, 85% of Deel's candidates used AI for take-home tests. micro1's AI interviewer raised the pass rate in Deel's human interviews from 10% to 50%. That improvement helped Deel reduce recruitment costs by over 80% while also improving candidate quality.